**Where reply ratings go in Claude Desktop 3P**

Feedback given with the **Good response** and **Bad response** buttons in the Claude tab is delivered to the organization's own telemetry collector rather than to Anthropic. The buttons exist in Claude Desktop 20.3155.0 or later on third-party (3P). For every rating, the collector receives the rating itself, the selected reason, and the typed comment, while the conversation is left out. Turning off `otlpContentCapture` doesn't keep that text out. The record's name is `custom3p_reply_rated`.